Two kinds of exception come up when configuring a filesystem sandbox: a readable spot inside a region that is otherwise hidden, and a protected spot inside a region that is otherwise writable. Supporting both requires the allow to win for reads and the deny to win for writes. That is why, in Anthropic Sandbox Runtime (srt), `allowRead` beats `denyRead` while `denyWrite` beats `allowWrite`, a deliberate asymmetry.